The log entry `IP validation failed: <ip> is not a private address` comes from the proxy of an MCP tunnel on Claude Platform (research preview). It means the hostname of an upstream MCP server resolved to an address outside the ranges the proxy dials by default, namely the RFC1918 blocks `10.0.0.0/8`, `172.16.0.0/12` and `192.168.0.0/16`. The check exists to protect against SSRF (server-side request forgery).